The full setup of the `legal-builder-hub` cold-start interview, in the anthropics/claude-for-legal repository, takes about 15 minutes. Beyond what the 2-minute quick setup covers, it adds a calibrated starter pack of community legal skills matched to the user's practice, update notification preferences, and an industry/team-size signal for recommendations. It also writes a trusted-sources policy to `allowlist.yaml`, with registries, publishers and licenses seeded from the user's deployment context.